On a shared Linux workstation, an animation studio's technician linked each artist's AWS `config` file to a copy inside a project folder. Those artists now connect from Claude Desktop (7.37095.0 or later) over SSH, and the Claude Code engine signs in to Amazon Bedrock with the workstation's profile.

The links should go. The host's AWS files decide which AWS account receives the engine's requests and which `credential_process` program runs, outside the sandbox. To protect them, the technician does the following:

* Uses regular files, not links, in their own folder directly under the home directory, such as `~/.aws`, with no project files in it.
* Lets only the user who signs in read or write the files and folder.
* Sets `allowedWorkspaceFolders` so that sessions don't start in the home directory itself.
* Prefers credentials that expire.